Cloud environments and self-hosted environments share a single resource type in the Anthropic Terraform provider, so either kind is declared as `anthropic_beta_environment`. A human-readable string in `name` is the only argument the schema requires:

```terraform
resource "anthropic_beta_environment" "example_beta_environment" {
  name = "python-data-analysis"
}
```

Everything else can be left out. The optional arguments are `config`, `scope`, `description`, `betas`, `deletion_protection` and `metadata`, the last of which stores string key-value pairs supplied by the user.